Players of a mystery game built on Claude Opus 5.6 stare at a still screen while the narrator works out the next scene, and then the reasoning summary appears all at once. The studio's workaround closes the Claude API stream and tries again, which doesn't help. On Claude Opus 5.6 and Claude Sonnet 5.6, each thinking summary arrives in the stream only after the reasoning ends, and no request setting changes that timing. The game should keep the stream open. Two beta options can fill the wait. Streaming an estimated token count shows that thinking is making progress. Thinking titles, requested with `display` set to `"titles"` in the `thinking` parameter, show what Claude is working on and take the place of summaries. Titles come only on streaming requests, and not every thinking block gets one.